"Can all of this ship as one thing?" asked Felix, an engineering lead. His team's Claude setup had grown into written review guidelines, a link to an internal API, a routine that people trigger by name, and a helper that takes on part of larger jobs.

A plugin is an installable package for Claude, and one plugin can hold four kinds of component that match his list:

- **Skills:** written instructions that Claude loads when a task calls for them.
- **MCP connectors:** connections to external services, such as an internal API.
- **Commands:** items that the user runs by name.
- **Agents:** helpers that Claude delegates parts of a task to.

The package is installed once and can be shared with others. Felix should note one limit: chat uses a plugin's skills, commands, and connectors, while Cowork and Claude Code also run its agents.